**`.claude/skills/` in Claude Code**

`.claude/skills/` holds a project's skills for Claude Code. Each skill is a folder that contains a `SKILL.md` file plus any supporting files it needs. A skill loads in one of two ways by default: you invoke it by typing `/skill-name`, or Claude invokes it after matching the current task to the skill.